**Troubleshooting: Claude Desktop blocks all remote downloads and refuses WSL sessions on Windows**

*Symptom.* After an administrator adds `remoteFileDownloads` to the Windows machine policy (`HKLM`), users can't download any file from their SSH hosts, and Claude Desktop also refuses Code sessions in WSL. Machine policy already sets `disableWslSessions` to `false`, which makes the refusal look wrong.

*Likely cause.* The value is misspelled. `remoteFileDownloads` controls which files users can download from an SSH host or a WSL Code session, and it recognizes `limited`, `all` and `none`. Capitalization is not the problem, because Claude Desktop ignores letter case, so `Limited` and `LIMITED` both work. A value such as `limted` or `limit` is a typo, and Claude Desktop handles a mistyped value as `none`. On Windows, a typo in machine policy has a second consequence: the app refuses WSL sessions, and `disableWslSessions` set to `false` does not override that refusal.

*Fix.* Correct the spelling in the machine policy and redeploy it. A new value that comes from device management applies without a relaunch, and the same holds for values from the Enterprise Admin Console or a bootstrap server.

*If the spelling is correct but WSL or shell behavior still changed.* The policy itself may be responsible. Any Claude Desktop profile or policy delivered through device management alters how WSL sessions and shell commands in Code sessions work on that device, and this is true even when `remoteFileDownloads` is the only key it holds.